With split-horizon DNS, a Claude Code self-hosted runner may need to clone from a different host name than the one in a repository's source URL. The runner can swap the host in `https://` source URLs before cloning, keeping HTTPS, when you pass `--git-host-rewrite` with a `<from>=<to>` pair. Pass it once per host pair. No rewrite happens by default, and the command line is the only place to set it. This applies to self-hosted environments, a Team and Enterprise public beta for running Claude Code cloud sessions on your hosts.

```bash
--git-host-rewrite a.example.com=a.corp.example.com \
--git-host-rewrite b.example.com=b.corp.example.com
```